# Four Sonnet generations and one `thinking` setting

A team that upgrades along the Claude Sonnet line finds that the Messages API `thinking` field follows different rules at every step. Two modes matter here. Adaptive thinking (`"adaptive"`) lets Claude determine whether and how much to think. Extended thinking (`"enabled"`) has Claude think against a token budget.

**Claude Sonnet 4.6.** Thinking stays off until a request asks for it, and `"disabled"` is accepted too. Both `"adaptive"` and `"enabled"` work, but `"enabled"` is deprecated, and `"adaptive"` is the value to send whenever a model takes both.

**Claude Sonnet 5.** The default flips: a request without the field gets adaptive thinking. `"enabled"` returns a 400 error. `"disabled"` still switches thinking off, and it carries no effort restriction of the kind that Claude Opus 5 and Claude Haiku 5.5 impose.

**Claude Sonnet 5.5.** Adaptive remains the default, and both `"disabled"` and `"enabled"` are rejected with a 400 error. The way to skip up-front thinking is a type that this model alone accepts:

```json
{
  "thinking": {"type": "between_tools"},
  "output_config": {"effort": "medium"}
}
```

Effort, the setting for how much work goes into the whole response, must be `low`, `medium`, or `high` here. At `xhigh` or `max` the request returns a 400 error.

**Claude Sonnet 5.6.** No off switch remains. Omitting the field or sending `"adaptive"` yields adaptive thinking, while `"disabled"`, `"enabled"`, and `"between_tools"` each fail with a 400 error. Claude Opus 5.6, Opus 5.5, Fable 5.2, Fable 5.1, Fable 5, Mythos 5.2, Mythos 5.1, and Mythos 5 follow this same rule.

Of the four `type` values, `"adaptive"` is the only one that all four Sonnet models accept.